**We locked our Amplitude key pair to GET in Claude Tag. If we also add the sign-in connector, does that same read-only rule cover it?**

It doesn't. The `GET` method restriction belongs to the API key route, and it governs only that route's key pair. With the **Sign in to Amplitude as Claude** route, Amplitude is what decides what can be read or changed: the signed-in user's roles and project access apply to each request Claude sends through the connector. Since Amplitude's MCP tools can create and edit content, the way to limit Claude there is the dedicated user's role, such as Viewer. When Claude should be held to read requests, use the API key route.